Anthropic's Notion case study describes two challenges. The first was findability: Notion users produce enormous amounts of knowledge, including meeting notes, project docs, process guides and product specs, and it had to be made findable. The second emerged as agents became capable of producing real work. Most agent interactions are one-to-one, meaning one person working with one agent on one machine, with no visibility into what agents produce, no approval workflows and no way for colleagues to step in and iterate together.